**The `"titles"` value of `thinking.display` (Claude API, beta)**

`"titles"` is a value for `display` in the Claude API's `thinking` parameter. It requests thinking titles, a beta feature that shows what Claude is working on while it reasons. Two limits apply. Titles are delivered only on streaming requests, so a non-streaming call gets none. Within a stream, some thinking blocks may have no title either. The fragment below shows the field on its own:

```json
{
  "thinking": {
    "display": "titles"
  }
}
```